**One approved host list for the whole company**

An IT administrator, Samuel, curates the list of hosts that his company's agents may reach. Developers keep extending it with entries in their personal and project settings, and he wants only the central list to count.

The `allowManagedDomainsOnly` field of `SandboxNetworkConfig`, the sandbox network configuration in the TypeScript Agent SDK, does this. It defaults to `false` and is managed-settings only. When it is set in managed settings, only `allowedDomains` entries and `WebFetch(domain:...)` allow rules from managed settings are honored, and allow entries from user, project, or local settings are ignored. `allowedDomains` is the list of domain names that sandboxed processes can access without approval. For an application built on the SDK, Samuel's developers pass `allowManagedDomainsOnly` through the `managedSettings` option.